When a Claude Managed Agents client has both partial text from live previews and a finished message, it needs to know which to trust. The finished one wins: authority always rests with the buffered `agent.message` event, emitted once the model request ends. For the same reason, handling previews is optional, and code that skips the incremental preview events loses nothing in completeness or correctness.